**Q: Which inputs can I attach to a timed run? I have a spreadsheet that I was hoping to upload so the agent reads it each morning. The server is self-hosted Claude Managed Agents.**

An uploaded file won't work there, and neither will a repository. For a scheduled deployment, which starts an agent session at set times, a self-hosted server accepts two kinds of input:

* **Initial events:** user messages only
* **Resources:** memory stores only

Apart from those limits, setup matches the hosted service. Point your client at your own server first, then create the scheduled deployment as you would on hosted Claude Managed Agents.